**Do credentials and domains in a Claude Tag bundle use different API shapes? And if I delete a credential by mistake, can I restore it?**

They share one pattern in the Claude Tag API (beta, Claude Enterprise plan). Credentials live under `/bundles/{bundle_id}/credentials`, and domain entries, which allow or block hosts, live under `/bundles/{bundle_id}/domains`. On either path, `GET` lists the items and `POST` adds one. Append `/{id}` to work on a single item: `GET` reads it, `POST` updates it, and `DELETE` deletes it.

You can't restore a deleted credential. Deleting it also deletes its secret, and that can't be undone. Reading a credential never returns the secret either. Some credential types, such as OAuth sign-ins, are read-only in the API and are added, changed and deleted in claude.ai.